For a task that is large or heads in several directions, the Baton plugin for Claude Code gives Claude an order of work. The goal is fixed before anything else. Research follows from several angles, in parallel rounds limited to two at most. Sourced facts and open questions are to stay separate as the plan is built. These instructions make up the skill named `baton-plan`.